The `details` object on an error from the Claude platform's beta Environments API has a type specific to that error and repeats the `error_code`. For example, `BetaEnvironmentArchivedErrorDetails` holds `error_code: "environment_archived"`, and `BetaInvalidMetadataErrorDetails` holds `error_code: "invalid_metadata"`. The layout for the archived case looks like this:

```
error_code: "environment_archived"
details: BetaEnvironmentArchivedErrorDetails
  error_code: "environment_archived"
```